**`/plugin` argument autocomplete in Claude Code**

`/plugin`, the Claude Code slash command for working with plugins, gained autocomplete for its arguments in version 2.1.157, released May 29, 2026. The suggestions covered three kinds of argument: the command's own subcommands, the names of plugins already installed, and plugins offered by known marketplaces. Each of the three could be completed while typing after `/plugin`.